**Tracking who came aboard during a rollout**

A training coordinator at a water utility runs orientation sessions for staff who are new to Claude for Government. Each week the administrator helps him by comparing the member list against last week's printout to spot the additions.

Release 2026.12.07.1 put this information in two places. An organization's **Users** page gained each member's **Joined** date and a **Newest** sort. The organization's **Analytics** page gained a **New members** count and a daily chart.

To build the invitation list, the administrator opens **Users**, sorts by **Newest**, and reads the **Joined** dates back to the last session. For the rollout report that goes to management, the administrator opens **Analytics** and takes the **New members** count, using the daily chart to show which days brought the most arrivals.